An advertiser who wants to set up a split test (an A/B comparison of variants) on Pinterest Ads, or to make sense of one, can be testing creative, targeting or optimization. Both tasks, design and interpretation, are assigned to one skill in the Claude marketplace plugin Pinterest Ads Optimizer - Automations.app, whose skills are described as read-only. That skill is named `pinterest-ads-ab-test`.